**Can Claude Haiku 5.5 look at a photo of a whiteboard and send back a cleaned-up picture? And does it know about things from late 2026?**

It can take the photo, but the reply will be text. Claude Haiku 5.5 accepts text and images as input and produces text as output, so you could ask it for a written version of the whiteboard instead.

On recency, Claude Haiku 5.5 lists two dates, and both are June 2026: the training data cutoff and the reliable knowledge cutoff, which is the date through which the model's knowledge is most extensive and reliable. Late 2026 falls after both, so include that information in your prompt.